**Five misconceptions about Claude's SDK toolsets**

The browser and computer toolsets are in beta in the Anthropic Python and TypeScript SDKs. A driver is the class that operates the browser or desktop, and a member is one action that Claude can call, such as `navigate`.

**"The browser toolset filters URLs out of the box."** It checks no URL until you write a URL policy. Have one in place before the driver runs against anything but a throwaway browser.

**"Input edited in a hook goes through the checks again."** A before hook is code in an overridden `execute` that precedes the call to the parent's `execute`. By the time it runs, the URL policy, the file policy and `confirm` have finished. The hook may change the input, and the SDK does not examine the new value.

**"A tracing subclass leaves Claude's options unchanged."** Take a driver `MyBrowser` with three implemented members and a subclass `TracedBrowser(MyBrowser)` that overrides `execute`. The override makes the SDK count all members as implemented, so Claude is offered everything that is on by default, including actions the driver cannot perform. Disable those in the `configs` constructor option before using the subclass.

**"Driver code must handle calls to disabled members."** The SDK refuses such a call before your code runs. The opposite setting is stricter: enabling `read_console` in `configs` on a class that lacks it is a configuration error, unless that class overrides `execute`.

**"Every partner covers desktops."** Among the four partners that publish drivers, the computer toolset is served by Daytona and E2B. E2B alone has drivers for both toolsets.